A long list of things to build and a set of skill gaps to close came out of one question: with only the customers and their annual recurring revenue (ARR) in hand, what would a business designed for an agentic operating platform from day one build? Afterward, some agents came from individuals and some from functions, while an AI Ops team went deep on the biggest bets. CEO Wain Kellum described the exercise in Anthropic's customer story as the way his company, Canto, chose its starting point.